# Design note: OAuth client identity for a high-traffic Claude connector

**Context.** Our remote MCP server has one URL for all users, and we expect heavy traffic from the Claude connector directory. Users sign in with OAuth, so Claude needs a client identity at our authorization server.

**Options.** There are four sources for that identity. Claude can register itself through Dynamic Client Registration (DCR). It can identify itself with a Client ID Metadata Document (CIMD). Anthropic can hold a client that we create, which is the type `oauth_anthropic_creds`. Each customer can also enter their own client when they connect.

**Why not DCR.** Under DCR, every fresh connection causes Claude to register a new client. At high volume this can produce very large numbers of registered clients on our authorization server. CIMD and Anthropic-held credentials skip the registration call entirely, which is why both are preferred over DCR for servers that expect high directory traffic.

**Decision.** We use `oauth_anthropic_creds`. Our listing has no URL pattern, so this type is available to it.

**Work before we enter anything in the developer portal:**

- Create a confidential client for Claude in our authorization server, meaning a client ID and a secret.
- Register `https://claude.ai/api/mcp/auth_callback` as its redirect URI.

**Coverage by product:**

| Product | Client identity |
| - | - |
| claude.ai on the web | Anthropic-held client |
| Claude Desktop | Anthropic-held client |
| Claude mobile | Anthropic-held client |
| Cowork | Anthropic-held client |
| Claude Code | Its own CIMD, with a loopback redirect |

**Consequence.** The first four products share one client, and Claude Code isn't among them. Supporting Claude Code is a separate work item, built around its own metadata document and its loopback redirect.